**Reading an organization's connectors from Python**

To see which connectors an organization has, or to look up a single one by ID, a Python program using Anthropic's SDK makes one of two GET calls. Fetching the collection at /v1/organizations/connectors yields a `SyncPageCursor[BetaConnector]`, and fetching /v1/organizations/connectors/{connector_id} yields a single `BetaConnector`. The matching methods are `list(**params)` and `retrieve(connector_id, **params)`, and both sit on the beta resource `client.beta.organization.connectors`, reached from the SDK client `client`.

```python
all_connectors = client.beta.organization.connectors.list()
one_connector = client.beta.organization.connectors.retrieve(connector_id)
```